Every cluster needs the same three actions to get a server certificate from a new certificate authority (CA) that you supply to a Claude Enterprise MCP tunnel on Helm. Put `ca.crt` and `ca.key` in a Secret under a new name, note the old `certificates.caSecret` value before changing it to that name, and run setup. Be aware that the certificate goes live and a `helm rollback` won't reverse it. Setup runs through an upgrade at the recorded chart version and digest with `setup.force=true`; the install name shown is `mcp-tunnel`.

```bash
kubectl -n mcp-tunnel create secret generic <new-name> \
  --from-file=ca.crt --from-file=ca.key

helm upgrade mcp-tunnel \
  oci://us-docker.pkg.dev/anthropic-public-registry/charts/tunnel:<chart-version>@<chart-digest> \
  -n mcp-tunnel \
  -f values.yaml \
  --set setup.force=true
```